**I've written plenty of tool schemas for Claude. What should one look like for a tool whose whole job is to bundle other tool calls?**

The Claude Academy course "Claude with Google Cloud's Vertex AI" calls this a batch tool. Its Python schema is named `batch_tool`, carries the description "Invoke multiple other tool calls simultaneously", and takes an `invocations` array. Each item has a `name` string for the tool to invoke and an `arguments` object to pass to it.

```python
batch_tool_schema = {
    "name": "batch_tool",
    "description": "Invoke multiple other tool calls simultaneously",
    "input_schema": {
        "type": "object",
        "properties": {
            "invocations": {
                "type": "array",
                "description": "The tool calls to invoke",
                "items": {
                    "type": "object",
                    "properties": {
                        "name": {"type": "string", "description": "The name of the tool to invoke"},
                        "arguments": {"type": "object", "description": "The arguments to pass to the tool"}
                    }
                }
            }
        }
    }
}
```